An engineer running an invoice-extraction service on Azure Kubernetes Service sees every attempt to log in to the Claude API rejected. The response says only `Authentication failed`, and adding more client-side logging reveals nothing new.

The service uses Workload Identity Federation, which swaps a Microsoft Entra token for an Anthropic access token at `POST /v1/oauth/token`. When that exchange fails, the response is opaque: a `401` `authentication_error` with the message `Authentication failed`.

The deny reason is shown in the Claude Console, on the authentication history page at `platform.claude.com/keys/workload-identity?tab=history`. The engineer should read it there first. The next step is to decode the JSON Web Token that Entra issued and compare its claims, such as `iss` and `aud`, with the registered federation issuer and the federation rule that matches the token.